Each access token that Claude Platform Linked billing (beta) issues for a customer is an OAuth credential tied to that one customer, and it can't bill anyone else. A bug or a leak in the code that holds it therefore affects a single customer's bill. The token still has to be kept secret: any holder can bill that customer until the token expires, and it lasts at most 1 hour.